A DevOps engineer is writing a script that formats each file Claude Code edits. The file name comes from outside the script, and he worries about names containing spaces or paths that climb out of the project.

He is writing a command hook, which receives JSON input on stdin and runs with his full user permissions. Five practices apply to Claude Code hooks:

* Validate and sanitize inputs instead of trusting them blindly.
* Always quote shell variables: `"$VAR"`, not `$VAR`.
* Block path traversal by checking for `..` in file paths.
* Use absolute paths for scripts.
* Skip sensitive files such as `.env`, `.git/`, and keys.

The start of his script can apply several of them:

```bash
#!/bin/bash
INPUT=$(cat)
FILE_PATH=$(echo "$INPUT" | jq -r '.tool_input.file_path // empty')

if [[ -z "$FILE_PATH" || "$FILE_PATH" == *..* || "$FILE_PATH" == *.env* || "$FILE_PATH" == *.git/* ]]; then
  exit 0
fi
```